Asked by his board whether AI spending on marketing pays back within a year, a chief financial officer looks for a company that has published numbers. The Claude case study on Cox Communications, dated June 29, 2026, reports four. With Claude, the broadband provider achieved a 7x return on its first year of AI investment. It also drove 55% faster speed to market and 40% higher campaign efficiency. The fourth figure needs careful wording in a board memo: the case study describes an early indication of a 2-point lift in B2B (business-to-business) marketing conversion. The officer should therefore present that lift as an early signal and attribute all four numbers to the case study on Cox.